To ground Claude in a set of support articles, put the articles in the prompt, giving each an identifier, a heading and a body. Those three go in `<id>`, `<title>` and `<content>`, every article becomes an `<entry>`, and the whole collection is wrapped in `<kb>`, short for knowledge base.

```xml
<kb>
  <entry>
    <id>2</id>
    <title>Connect to VPN</title>
    <content>1. Install GlobalProtect from software center
2. Open GlobalProtect, enter "vpn.ourcompany.com"
3. Use AD credentials to log in</content>
  </entry>
</kb>
```